Listing the compliance activities that belong to a tenant takes a single GET request in Anthropic's Compliance API. The activities returned are those of the authenticated tenant, and the URL path carries no placeholder to fill in. Anthropic's reference names this operation "Query compliance activities" and serves it at the following path:

```http
GET /v1/compliance/activities
```